The `--member="user:you@example.com"` flag points an IAM binding at a personal Google account, which is how you give yourself access to Claude Models on Google Cloud (Anthropic managed) for local development:

```bash
gcloud projects add-iam-policy-binding my-project-id \
  --member="user:you@example.com" \
  --role="roles/claude.user"
```

Swap in your project ID for `my-project-id` and your Google account's email address for `you@example.com`. Running it requires permission to change the project's IAM policy. The command `gcloud config get-value project` prints the project gcloud is currently using.